Users of the Claude for Small Business plugin should know that Anthropic's use of their data depends on which Claude plan they have. There is one policy for individual plans and a separate policy for Team and Enterprise plans. The policy to read is the one matching the plan under which Claude and the plugin are being used.